A site reliability engineer comparing request logs notices that, partway through one Claude Code conversation, reminder text moved from system entries into user messages. It happened right after a `400` such as `Unexpected role "system"` came back through his team's LLM gateway, the proxy in front of the model provider.

This is Claude Code's automatic retry. For Claude Opus 4.8, models released after it, and unrecognized model IDs, Claude Code sends some reminder and attachment text as `role: "system"` entries inside the `messages` array. When the upstream rejects such an entry, Claude Code moves the mid-conversation system text into user messages and retries once. After a successful retry, later requests in that conversation keep the text in user messages until the developer runs the `/clear` command or the conversation compacts. He should keep forwarding the upstream's error body unmodified so the rejection stays recognizable.